**The zero data retention note I found talks about "the JSON schema" as if it were written for structured outputs. Why would it say anything about my `strict: true` tools on Claude?**

It applies to them because the two features run on one grammar pipeline. Structured outputs return validated JSON responses, and strict tool use (`strict: true` on tools) compiles each tool's `input_schema` into a grammar through that same pipeline, so the zero data retention (ZDR) terms explicitly cover both on the Claude API. Eligibility is qualified, and restrictions apply to Covered Models. Your prompts and Claude's outputs are not stored. Only the JSON schema is cached, for up to 24 hours since last use, and for a strict tool that schema is its `input_schema`.